While reviewing a colleague's pull request for a home-repair consultation app, Tunde notices that the sound and camera settings sit loose at the top level of the join settings, and he cannot tell whether the inactivity limit is meant in seconds or minutes.

He compares it with the minimal React Native `joinSession` example for the Zoom Video SDK in the Zoom plugin, a partner-built plugin in anthropics/knowledge-work-plugins. There, audio and video each get a nested object, and the timeout field carries its unit in its name:

```ts
audioOptions: { connect: true, mute: false },
videoOptions: { localVideoOn: true },
sessionIdleTimeoutMins: 40,
```

`connect` and `mute` belong inside `audioOptions`, and `localVideoOn` belongs inside `videoOptions`. The session idle timeout, `sessionIdleTimeoutMins`, is expressed in minutes, so the example's value of 40 means 40 minutes. Tunde asks his colleague to nest the options the same way.